Verbosity bias is the tendency of LLM judges, models that grade other outputs, to prefer longer answers. It matters in any Claude Platform eval that uses such a judge, because the preference appears reliably when nothing is done about it. The countermeasure is an explicit instruction telling the judge not to reward length for its own sake.